**Breaking down cache creation tokens by lifetime**

The single figure `cacheCreationInputTokens` does not separate one cache lifetime from another. An app on the Claude Agent SDK for TypeScript that wants that breakdown can get it from version 0.3.311, which extended the `ModelUsage` type with a field per lifetime. The five-minute share is in `cacheCreationEphemeral5mInputTokens`, and the one-hour share is in `cacheCreationEphemeral1hInputTokens`.